**Q: Did monday.com just put an agent layer on top of its existing backend and leave the data side alone?**

No. Alongside the agent layer, monday.com invested in monday DB, according to Anthropic's August 20, 2026 article on the company's agent-first rebuild. The purpose was to let the data infrastructure support the volume, speed, and complexity of agents operating across an organization. monday.com's team presents that investment under its lesson that capability needs infrastructure to match, which holds that agents perform at a different level when grounded in live project data, team history, and structured workflows, and that the backend has to hold at enterprise scale.